**Finding skills built by Notion, Canva, Figma and Atlassian**

Notion, Canva, Figma, Atlassian and other partners have built skills for Claude, that is, repeatable workflows Claude can be taught. To browse them, a user goes to claude.com/connectors, where they have been available since Anthropic's announcement of December 18, 2025. Anthropic calls this growing collection of partner-made work the skills directory.